Two of the checks in Olu's test suite keep causing trouble. He built a skill that summarizes revenue for a chain of bakeries. One check cannot be graded by anyone, and the other fails on summaries whose figures are correct.

Both are weak assertions, in the terms of Agent Skills evaluation, where an assertion is a verifiable statement about what the output should contain or achieve. They are weak in opposite ways:

- `"The output is good"` is too vague to grade.
- `"The output uses exactly the phrase 'Total Revenue: $X'"` is too brittle, because correct output with different wording would fail.

Olu replaces them in `evals/evals.json` with statements that are specific, observable or countable and that don't depend on exact phrasing, such as `"The chart title or caption mentions revenue"` and `"The chart shows exactly 3 months"`.